**How do I deploy the scheduled Claude for Legal agents as Claude Managed Agents?**

Export your API key and run the deploy script once for each agent you want, passing that agent's slug:

```bash
export ANTHROPIC_API_KEY=sk-ant-...
scripts/deploy-managed-agent.sh reg-monitor
scripts/deploy-managed-agent.sh renewal-watcher
scripts/deploy-managed-agent.sh docket-watcher
scripts/deploy-managed-agent.sh diligence-grid
scripts/deploy-managed-agent.sh launch-radar
```

Those five slugs correspond, in order, to the regulatory feed monitor, the renewal watcher, the docket watcher, the diligence grid and the launch radar. The script lives in the anthropics/claude-for-legal repository, and the agents are deployed behind your own orchestrator.